**Can I put reference docs into a Claude Managed Agents memory store before the agent ever runs?**

Yes. A memory store (public beta) is a workspace-scoped collection of small text documents that persists across sessions, and seeding it ahead of time is optional. In the Python SDK, call `memories.create` with the store ID as the first positional argument, followed by a `path` and the `content`:

```python
store = client.beta.memory_stores.create(
    name="User Preferences",
    description="Per-user preferences and project context.",
)
client.beta.memory_stores.memories.create(
    store.id,
    path="/formatting_standards.md",
    content="All reports use GAAP formatting. Dates are ISO-8601...",
)
```

No session has to exist for this call. The SDK sets the `agent-memory-2026-07-22` beta header on it automatically. Once a session attaches the store, the agent can read the seeded file with its ordinary file tools.